**Briefing: how Claude Cowork is used across Jamf**

**Background.** Jamf, which manages and secures Apple devices for more than 70,000 customers worldwide, is a large software company in North America. Anthropic's customer Q&A reports that all 16 Jamf departments received Claude Enterprise, and that the engineering team then took up Claude Cowork to swap spreadsheets and checklists for guided, reusable workflows.

**Who is adopting it.** Jamf software engineer Nick Benyo said his biggest surprise was that engineers were not driving the broadest adoption. People across the organization used Cowork for data blending, analysis and dashboard building, and he said bespoke dashboarding "has been huge." Work that once needed a BI tool or an engineer's help was being done by the staff themselves in minutes. According to Benyo, nobody had to teach them to write a skill or explain what an MCP server is.

**A workflow in use.** Jamf's software vendor review has 12 questions and clear steps, yet reviews were often late because of the startup cost of researching a vendor's capabilities by hand. A Cowork skill, meaning a guided workflow that colleagues can rerun, researches the vendor, drafts answers and takes the reviewer through each answer for approval.

**What is being explored.** Most of Jamf's Cowork work up to the interview had been read-heavy, Benyo said, and he called shared read/write between users the most exciting piece. The team was exploring a skill that would give engineers a guided template for workshopping ideas and walking through feasibility. It would write the output to a persistence layer and use similarity search to connect them with others working on something related.